**Q: New to Claude for Manufacturing. Where does the daily production report end up? I got a short reply and expected pages of tables.**

The short reply is intended. The `daily-production-report` skill saves the full morning report as an HTML page at `report-output/morning-report.html`, a single file saved over the last run's. The reply is a summary of about 150 words, 200 at most, and it names that path. Two cases work differently. If there is no way to write a file, the full page is printed in the reply instead. If the request picks or skips sections, it is not the whole report, and those sections go in the reply in full.